A paralegal writing a team guide to the Regulatory Legal plugin for Claude finds two entries with "gap" in the name. He understands the one that lists open items, but he cannot tell what the other is for or how to describe it to colleagues.

That other entry, `gap-surfacer`, is a reference skill. It is the shared gap- and comment-tracker framework behind two commands:

```
/regulatory-legal:gaps
/regulatory-legal:comments
```

The first command is the open gaps tracker, and the second reviews open comment periods and tracks their deadlines. As the framework under both, `gap-surfacer` tracks open policy gaps together with their remediation status, meaning where the fix for each one stands. It also ingests gaps from `policy-diff`. In his guide, he can list the two commands as the things lawyers use and describe `gap-surfacer` as the framework that backs them.